# Briefing: Validation Rules for Claude Code Plugin Agent Files

An agent file in a Claude Code plugin has two parts: YAML frontmatter that holds its settings, and a Markdown body that serves as its system prompt. The plugin-dev toolkit's agent-development skill, published in `anthropics/claude-plugins-official`, states what each part must satisfy.

**Frontmatter fields.** Four fields are required and one is optional.

| Field | Required | Format |
|---|---|---|
| `name` | Yes | lowercase-hyphens |
| `description` | Yes | Prose triggers |
| `model` | Yes | inherit/sonnet/opus/haiku |
| `color` | Yes | Color name |
| `tools` | No | Array of tool names, such as `["Read", "Grep"]` |

**Identifier.** The value in `name` must be 3-50 characters long and may contain only lowercase letters, numbers and hyphens. Its first and last characters must be alphanumeric, and underscores, spaces and special characters are not allowed. The skill lists `code-reviewer`, `test-gen` and `api-analyzer-v2` as valid. It rejects `ag` as too short, `-start` for beginning with a hyphen and `my_agent` for its underscore.

**Description.** This field, which says when Claude should trigger the agent, must be 10-5,000 characters long and must include triggering conditions and examples. The skill considers 200-1,000 characters with 2-4 examples to be best.

**System prompt.** The permitted length is 20-10,000 characters, and the skill names 500-3,000 characters as best. Its structure should make the responsibilities, the process and the output format clear.

For both the description and the system prompt, the skill gives a permitted range and a narrower recommended one, so a text can be valid while falling outside the range that the skill calls best.